**Q: I think adding a workspace to a federation rule and checking which workspaces it has both go through the same URL in the Claude API. Am I remembering that right?**

Yes. Both use the rule's `workspaces` sub-path, and only the HTTP method differs:

```
POST /v1/organizations/federation_rules/{federation_rule_id}/workspaces
GET  /v1/organizations/federation_rules/{federation_rule_id}/workspaces
```

**POST** adds a workspace to the federation rule identified by `{federation_rule_id}`, and **GET** lists that rule's workspaces. Each call needs an OAuth access token with the `org:admin` scope, from `ant auth login --scope org:admin` or a workload identity federation rule. Admin API keys are not accepted for either one.